A homework helper guesses how hard each question is and adjusts how much the model reasons on every Claude API call. In long study sessions, prompt cache reads keep dropping whenever the difficulty guess changes.

The settings involved are the top-level `thinking` and `effort` values. Changing either one always invalidates the messages cache, the tier that holds the conversation. The damage can be wider: on models that render the thinking configuration ahead of tools and system, the tools cache and system cache are invalidated too. Whether those two tiers survive is model-specific.

The recommended design is to pin thinking and effort settings per route instead of varying them per request. The helper could have one route for quick vocabulary checks and another for multi-step math, each with its own constant configuration.